Two identifiers for the same workspace sit in a DevOps trainee's notes: one that Slack assigned and one from the workspace object's own `id`. She needs to look up a channel where Claude is set up, and she does not know which to use.

In the `anthropic_beta_claude_tag_slack_channel` data source of the Anthropic Terraform provider (public beta), the `find_one_by` argument requires `slack_workspace_id`. This names the Slack workspace whose Claude Tag channels to list, and it must be Slack's identifier, the same value found in the channel object's `slack.workspace_id`. It is not the workspace object's `id`. Slack's workspace identifiers start with `T`, which helps her tell the two apart.

```hcl
data "anthropic_beta_claude_tag_slack_channel" "lookup" {
  find_one_by = {
    slack_workspace_id = "T0123ABCD"
  }
}
```

The argument `find_one_by` is itself optional, but `slack_workspace_id` is required inside it.